A ski resort's snow-report writer reaches Claude Opus 5.6 by two routes: the Claude API and Claude Models on Google Cloud (Google managed). The developer wants one alert for "this account isn't set up for the model," and has it watching for status 400 only.

That alert would miss half the cases. Claude Opus 5.6 requires 30-day data retention unless the organization is eligible for zero data retention (ZDR), and each platform reports the gap in its own way:

* **Claude API:** a request that doesn't meet the requirement returns a 400 error.
* **Claude Models on Google Cloud (Google managed):** requests return a 403 error until data sharing is turned on.

The Google route therefore needs a check for 403, and the remedy is to turn on data sharing. A Google Cloud project approved to use Claude Opus 5.6 with ZDR is exempt from that step.